Knowing only that "a model" generated an eval's expected answers is not enough when Claude models or prompts are being compared. References that came out of a model pull similarity-based scores toward that particular model, so readers of the results need its name. They also need to be able to tell such references apart from ones that a person wrote or that a person verified. Recording this origin as a tag gives the ground truth its provenance.